A site reliability engineer named Tomás is on call at night and wants a quick terminal check of which agents his team has on AWS. His shell already holds an AWS access key, a secret key, a session token and a region, and he would rather not write a program.

One curl command to the List Agents endpoint of Claude Managed Agents on Amazon Bedrock (beta) does the job. The `--aws-sigv4` option signs the request with AWS SigV4, the AWS request-signing scheme, and `--user` supplies the key pair. The session token travels in the `x-amz-security-token` header, alongside the version and beta headers:

```bash
curl https://bedrock.$AWS_REGION.amazonaws.com/anthropic/v1/agents \
    -H 'anthropic-version: 2026-10-21' \
    -H 'anthropic-beta: managed-agents-2026-04-01' \
    --aws-sigv4 "aws:amz:$AWS_REGION:bedrock" \
    --user "$AWS_ACCESS_KEY_ID:$AWS_SECRET_ACCESS_KEY" \
    -H "x-amz-security-token: $AWS_SESSION_TOKEN"
```

The region appears twice, in the host name and in the signing string, which ends in `bedrock`. A successful call returns status 200 with the agents in `data`.